At a catering business, a quote generator sends a supplier's tool-server address and token along with every Claude call. The developer is now rebuilding it as an agent and is about to paste the same token into the agent's definition.

Claude Platform handles Model Context Protocol (MCP) servers differently in the two products involved.

In the Messages API, the MCP connector (beta) works per request. Each request passes `mcp_servers` and a matching `mcp_toolset` in `tools`, and this is what the quote generator does today.

In Managed Agents, the MCP servers are declared on the agent. Credentials come from elsewhere: each session supplies them by referencing a vault, so secrets stay out of the agent definition. For the rebuild, the developer declares the supplier's server on the agent and has each session reference a vault for the credentials.